A small request is enough to adjust what a Claude Tag domain entry matches: an update can carry a new list of methods and nothing about the hosts. Turning a host rule from permitting Claude's requests into refusing them, or the reverse, asks for additional fields in the update. Developers at Claude Enterprise organizations, the only ones with access to the beta Claude Tag API, should treat this case, switching an entry between allow and block, as distinct from a match-only edit.